Clients of a personal-training app tell the coaching agent about their favorite exercises and home equipment, and by the next conversation it has to be told again. The developer's workaround is a database table of notes that gets pasted into the opening message each time. The agent runs on Claude Managed Agents, Anthropic's fully managed harness for running Claude as an autonomous agent.

Memory for Claude Managed Agents is the platform feature to use for what the agent should retain. It became available in beta on April 23, 2026.

No memory-specific header was introduced. Memory was released under the standard header that all Claude Managed Agents endpoints require:

```
managed-agents-2026-04-01
```

Since the app's requests already include that value, the developer can begin integrating memory with the same header, bearing in mind that it was released as a beta.